At a battery materials lab, an agent works through literature and simulation notes for hours at a stretch. Claude Opus 5.6 handles the routine runs, but the lead developer wants something stronger for the few investigations that are hardest and longest.

Claude Fable 5.2 is the Claude API's step up from Claude Opus 5.6 for the hardest long-running agentic and research tasks. Requests select it by setting `model` to `claude-fable-5-2`. It costs 2x Claude Opus 5.6 pricing, so the lab routes only those investigations to it and leaves the rest on `claude-opus-5-6`, the recommended default for most work.

Like Opus 5.6, Claude Fable 5.2 requires 30-day data retention unless the organization qualifies to use it with zero data retention (ZDR). With a ZDR arrangement or on a cloud platform, check the model-specific requirements first; an unmet requirement produces a 400 error.